A freelance developer has agreed to build a small AI service for a client and wants Claude to help with both halves of the job: writing the thing and getting it running in the cloud. She would like one add-on that covers both.

Blaxel, a plugin listed in the Claude plugin marketplace, is described as providing Blaxel agent skills for building and deploying AI workloads. It includes two skills. The first, blaxel-sdk, is the Blaxel SDK skill, used for creating cloud sandboxes and deploying agents. The second, blaxel-cli, is the Blaxel CLI skill, used for managing Blaxel resources from the command line. The pair matches her job because one skill handles sandboxes and agent deployment while the other handles terminal work. To get both, she opens the Blaxel listing in the marketplace and selects Add to Claude.